Sofia, a freelance developer, has finished a Claude Code plugin that talks to a client's project tracker. She wants to try it on her own laptop before handing it over.

The plugin reaches the tracker through an MCP (Model Context Protocol) server, which supplies tools that her commands call. For this case the tool-usage guide in the mcp-integration skill of Anthropic's plugin-dev toolkit gives five steps for local testing:

1. Configure the MCP server in `.mcp.json`.
2. Install the plugin locally in `.claude-plugin/`.
3. Verify the tools are available with `/mcp`.
4. Test the command that uses the tools.
5. Check the debug output with `claude --debug`.

The `/mcp` command shows the available servers, their tools and the full tool names, so step 3 lets Sofia confirm the tools are there before she runs her own command in step 4.